A calendar agent on the Claude API might define both `create_calendar_event` and `list_calendar_events`, and one response can hold more than one `tool_use` block requesting a call. Code that reads only the first block would miss the others. The hand-written approach walks through each `tool_use` block in `response.content`, dispatches on the tool name (`block.name` in the Python SDK), collects one `tool_result` per call in a list, and sends that whole list as the content of a single user message. That pattern is how a manual loop supports multiple tools and parallel calls.